**Moving a pandas DataFrame into MongoDB in one batch**

Tech news articles prepared in pandas have to reach the database before a chatbot can search them. In the Claude Cookbook's RAG tutorial for Claude and MongoDB (Python, published March 2024), the DataFrame is first turned into dictionaries, and the dictionaries are then ingested together as a batch. The converted data is held in a variable called `combined_df_json`. Conversion uses the pandas method `to_dict` with `orient="records"`, and the batch write uses PyMongo's `insert_many` on the `collection` object:

```python
# Data Ingestion
combined_df_json = combined_df.to_dict(orient="records")
collection.insert_many(combined_df_json)
```